Two region names sit in the notes of a developer setting up safeguards for a brewery group's internal supply-ordering assistant, `us-east-1` and `us-east-2`, and he assumes one is a typo.

Both are correct for Enterprise Frontier Safeguards (EFS), in beta on Claude Platform on AWS, because they apply to different things. Anthropic recommends `us-east-1` for the Amazon S3 bucket that serves as customer-owned storage. It recommends `us-east-2` for the **AWS region** setting of the new workspace, which avoids network transfer costs. The workspace recommendation isn't a requirement, so the brewery may pick another region. The choice deserves care, though, since a workspace's region can't be changed after creation. He labels the notes accordingly: bucket in `us-east-1`, workspace in `us-east-2`.